**Q: I'm setting up Claude Code on Windows and want its commands sandboxed. I assumed any WSL version would do, or maybe even plain Windows. Which should I use?**

Use WSL 2. Of the three Windows options for Claude Code, it is the only one that supports sandboxing. Native Windows and WSL 1 do not support it.

- **Native Windows** suits Windows-native projects and tools. It has no requirement, and Git for Windows is optional.
- **WSL 2** suits Linux toolchains or sandboxed command execution, and it requires WSL 2 to be enabled.
- **WSL 1** is the choice if WSL 2 is unavailable, and it requires WSL 1 to be enabled.

The decision depends on where your projects are located and which features you need. Since you want sandboxed commands, that points to WSL 2.